Three Claude Code errors share one layout: `AWS credentials expired or invalid`, `AWS authentication failed` and `Google Cloud credentials expired or invalid`. Each opens with that fixed phrase, follows it with an action hint, and closes with the API status. The hint in the middle changes with your setup, so only the opening phrase is stable enough to identify the error by. One example:

```text
Google Cloud credentials expired or invalid · refresh your Google Cloud credentials (application default sign-in, or the key file in GOOGLE_APPLICATION_CREDENTIALS) and retry · API Error: 401 ...
```